Submitting a short story to a literary magazine means filling in a web form and attaching a manuscript. A writers' app in Python has Claude Opus 5.6 handle the form, but the attachment step is never available to it. The developer considers switching on every optional ability at once.

In the Claude API's browser use tool, which lets Claude drive a browser that the application runs, `file_upload`, `read_console` and `read_network` are off by default. Each is turned on through the `configs` map on the toolset entry:

```json
{"type": "browser_toolset_20260801", "configs": {"file_upload": {"enabled": true}}}
```

Two conditions apply before enabling one: the executor (the application code that carries out Claude's actions) implements it, and the task needs it. Attaching a manuscript needs `file_upload`, so the developer implements that member and enables it. The form calls for no console or network reading, so those two stay off.